Model constants in the Claude SDKs name a model in code, and the one for Claude Opus 5.6 is obtained by updating to the latest version of the SDK. The size of that update decides whether more work follows. When the latest version is a new major version of the SDK, the project also has to migrate to API version `2026-10-21`.